**The scope of `ccr_agent_proxy_profile_updated`**

`ccr_agent_proxy_profile_updated` covers three parts of a Claude Tag Bundle in the Activity Feed: instructions, repositories and plugins. Credentials and domain entries fall outside it and are reported by `ccr_agent_proxy_credential_` and `ccr_agent_proxy_rule_` events. All of these `ccr_agent_proxy_` events give the Bundle's `id` in `profile_id`, with some replaced secrets as the exception. The Claude Tag API is a beta available only to Claude Enterprise organizations.